A bot that creates Zoom meetings for users and a backend automation that runs with no user login get the same advice on authorization. Each is matched to the example scope `meeting:write:admin`, a permission to create, update and delete meetings across all account users. The OAuth type recommended for both is Server-to-Server OAuth, according to the scopes reference in the partner-built Zoom plugin for Claude, found in the anthropics/knowledge-work-plugins repository.